**Reading a bucket's status from Python**

An infrastructure engineer at a ticketing company scripts the setup of every Claude workspace. One step is still manual: opening the Claude Console to see what state the company's Google Cloud Storage bucket is in.

The Admin API can answer that from code. The bucket is customer-owned storage for Enterprise Frontier Safeguards (EFS), the beta Claude Platform offering that keeps Sealed Safety Data in your own cloud account. In the API, Anthropic's record of the bucket is called an External Storage. Retrieve it by ID with the Python SDK and read `status.type`:

```python
client = anthropic.Anthropic()

storage = client.beta.organization.external_storage.retrieve(
    "estrg_01SDCCSbTxrXDpWc1phhtcfK"
)

print(f"status: {storage.status.type}")
```

Replace the example ID with your bucket's External Storage ID. The printed value is `pending_configuration`, `available`, `active`, or `draining`, and each matches a status under **Storage destinations** in the Claude Console.